**Status codes for extended thinking failures**

*Writing error handling for our Claude API client. What status and error type come back when an extended thinking request is misconfigured?*

Expect a 400 response with the type `invalid_request_error`. That covers five extended thinking errors, each with a fix in the request:

- The model doesn't support extended thinking: migrate to adaptive thinking and effort.
- `budget_tokens` isn't less than `max_tokens`, with interleaving not in effect: raise `max_tokens` or lower the budget.
- The budget is below 1,024: raise it to at least that.
- The budget exceeds the context window under the interleaved thinking beta: lower it to the window size or less.
- `tool_choice` forces tool use: switch to `auto` or `none`.

Since status and type are shared, the message text tells you which case you hit.